**Q: Before I let this loose on our codebase, I'd like to know its limits. What is Claude told not to do when it runs the code-modernization plugin's verify step, and could it hit a real database?**

The `modernize-verify` command of the code-modernization plugin for Claude Code sets several limits. Claude is told to write nothing in `legacy/`, the folder for the original code. It must never hand-edit the built code, the tests, an output or a result to improve a verdict, and it must never tick or approve anything a person owns.

On databases, the command tells Claude to read the configuration for the databases and services involved before running any test suite or the legacy code. If any of them is not a local or throwaway instance, Claude is to stop and ask you which environment to use.